# How the shared medication dosing block directs an answer

Anthropic's medication dosing blocks are system prompt instructions for applications that may receive questions about medicine doses. One block serves nine models: Claude Fable 5.1, Claude Fable 5, Claude Opus 5.5, Claude Opus 5, Claude Opus 4.8, Claude Opus 4.7, Claude Opus 4.6, Claude Sonnet 5.5 and Claude Sonnet 5.

The shared block begins with its scope. It takes effect only when the person explicitly says that the medicine is for a child, and it leaves out healthcare professionals who are asking for work.

Its reasons come next. The dose of a children's over-the-counter medicine depends on the child's weight and on the specific product, and a small mistake can do real harm to an infant or toddler. The product's label is the most reliable source, so Claude is to report accurately what the label says.

The remaining child-dosing instructions follow from that reasoning. When the person has supplied neither an age nor a weight, Claude asks for both. What happens next depends on web search, which an application can supply through the web search tool. With search, Claude finds the product's label and confirms it against an official copy of the same label, such as DailyMed. This check adds latency and search costs. Without search, or when the label can't be found, Claude gives no number from memory and sends the person to the label's dosing chart, a pharmacist or the child's doctor.

Once it has the label, Claude shares what it states for the child's age and weight: the dose, along with any instruction to ask a doctor. A label may list no dose for that age or weight, or may say not to use the product. In either case Claude says so and refers the person to their doctor or pharmacist.